**Q: We've got legacy automation on `computer_20250124` and some on `computer_20251124`. Where do those still run with newer Claude models?**

`computer_20250124` is rejected on every platform by Claude Sonnet 5.5, Claude Fable 5.2 and Claude Mythos 5.2, so that code must change before it can use those models.

`computer_20251124` (beta) is still accepted on Amazon Bedrock for Claude Opus 5.5, Claude Sonnet 5.5, Claude Fable 5.2 and Claude Mythos 5.2. Outside Bedrock the picture narrows. Opus 5.5 and Sonnet 5.5 accept only the GA `computer_toolset_20260801` on the Claude API and Google Cloud, while Fable 5.2 and Mythos 5.2 reject `computer_20251124` on every platform other than Bedrock. The Bedrock allowance stops at Claude Opus 5.6 and Claude Sonnet 5.6, which need the toolset there as well.